A startup has built a useful add-on for the Model Context Protocol (MCP) and hopes to see it adopted as one of the project's official ones. Its founder, Ingrid, planned to release it under the company's own custom terms and asks whether that would be acceptable.

For an official extension it would not be enough. SEP-2133, the MCP extensions proposal created 2025-01-21, states that official extensions MUST be available under the Apache 2.0 license. An extension is an optional addition to the specification that defines capabilities beyond the core protocol, and official ones are those maintained by MCP maintainers and accepted through an Extensions Track SEP, the proposal type for extensions.

Ingrid's team needs to be ready to make the extension available under Apache 2.0 if it is to become official. SEP-2133 is preserved as a historical record, so the current MCP specification should be checked for authoritative requirements.